Fewer permission prompts for common read-only operations was the effect when Claude Code 2.1.72 began auto-approving `lsof`, `pgrep`, `tput`, `ss`, `fd`, and `fdfind`. One release earlier, version 2.1.71 had done the same for eleven other commands: `fmt`, `comm`, `cmp`, `numfmt`, `expr`, `test`, `printf`, `getconf`, `seq`, `tsort`, and `pr`. Both sets were added to Claude Code's bash auto-approval allowlist.